When a cleaned-up prompt fails to lower the cost of a Claude-powered app, it is tempting to try one more round of edits, and then another. A cost-reduction search prevents that loop by committing to a specific cost bar ahead of the cleanup round. Missing the bar is then recorded as the finding that prompt changes have nothing more to offer here, and work on that lever stops. This advance commitment is called pre-registering the falsifier.